**Q: The Claude Academy chatbot has me writing an MCP client and an MCP server. So every MCP project needs both, right?**

Not usually. In real-world projects you typically implement either an MCP (Model Context Protocol) client or an MCP server, not both. You might build just a server to expose your service's capabilities to AI models, or just a client to connect to existing servers that other developers have built. The CLI chatbot in the Claude Academy course "Claude with Google Cloud's Vertex AI" includes both components purely for educational purposes, so that you can see how a client and a server communicate and work together. Its two-sided design is a teaching choice rather than the typical production pattern.